Apollo.io's connector for Claude enriches companies by using their website domains. From a domain, it finds details on a company's industry, headcount, revenue, and funding. The Claude marketplace listing for Apollo, a B2B sales intelligence and sales engagement platform, states that companies can be enriched one at a time or in batches.